A mechanical engineer sweeping a bracket's wall thickness up to its maximum sees the CAD model break at the thickest setting, and she wonders whether the whole run is spoiled. It is not. In the claude-for-manufacturing plugin (GitHub repository anthropics/claude-plugins-official), the `design-space-explore` skill generates design variants and describes them in a variant manifest, one row per variant. The manifest's contract treats self-intersecting geometry, and features that fail to rebuild at range extremes, as normal and not as a bug. Such failures do not abort the batch. Each one becomes a row with `status: regeneration_failed` and a `status_detail` explaining why, as in this excerpt from the contract's worked example:

```yaml
- variant_id: V-005
  parameter_values: { wall_thickness: 5.0, rib_count: 4 }
  status: regeneration_failed
  status_detail: "Rib fillets self-intersect at 5.0 mm wall with 4 ribs; feature Fillet3 failed to rebuild."
```